Henrik reviews code for a logistics company. A colleague's service receives a sign-in token from the Claude for Office add-in and acts on it at once, and Henrik wants to list what should be checked first.

With `entra_sso=1` in the manifest, the add-in sends an Entra JWT to the bootstrap endpoint, the admin-hosted handler for per-user config. The `claude-for-msft-365-install` bootstrap command says to validate it before trusting it:

- `aud` must be `c2995f31-11e7-4882-b7a7-ef9def0a0266`, the add-in's default app ID, or your own app's GUID if `graph_client_id` is set in the manifest. Any other value means the token wasn't minted for this.
- `iss` must be `https://login.microsoftonline.com/<YOUR_TENANT_ID>/v2.0`. Tokens from other tenants are rejected.
- `exp` must not have passed. Libraries handle this check, so it shouldn't be hand-rolled.

These `aud` values apply when `entra_scope` isn't set; with it, the token is an access token and `aud` differs.